**Q: Is `otel.SetTracerProvider` the only way to tell the Anthropic Go SDK which tracer provider to use, or can a client take one as an argument?**

A client can take one. The Anthropic Go SDK has a client option, `option.WithTracerProvider`, that accepts an OpenTelemetry tracer provider, the object that creates spans and hands them to your exporter. Pass it when constructing the client:

```go
provider := sdktrace.NewTracerProvider(sdktrace.WithSyncer(exporter))
defer provider.Shutdown(ctx)

client := anthropic.NewClient(option.WithTracerProvider(provider))
```

The propagator is a separate setting. OpenTelemetry for Go registers none by default, so call `otel.SetTextMapPropagator(propagation.TraceContext{})` too. Otherwise the SDK sends no `traceparent` header, and Claude API spans cannot join the trace.